`slack.workspace_id` on a Claude Tag API channel object (beta, Claude Enterprise organizations only) doesn't always hold a workspace's ID. A channel shared with a whole Slack Enterprise Grid can be stored under the Grid's own Slack ID, its Slack org ID, which starts with `E`, and then that value fills the field. The field is `slack.workspaceId` in Java, `slack.workspaceID` in PHP, and `Slack.WorkspaceID` in C# and Go. To fetch those channels, call List Slack Channels and pass the Grid's ID as `slack_workspace_id`.